**Q: I use `credential_expires_at` from result messages to warn users before their login runs out. For people signed in through the Enterprise Admin Console, the time looks earlier than their login's expiry. Which time is it?**

It is whichever ends first. Version 0.3.347 of the Claude Agent SDK for TypeScript changed `credential_expires_at` on result messages to also cover an Enterprise Admin Console sign-in. The field gives the earlier of two times: the end of that sign-in and the end of the login.

A value earlier than the login's end is expected when the Enterprise Admin Console sign-in ends first. Word your warning so that it fits either case.